Five sticky notes sit out of order on a whiteboard at a ski-resort booking company. The team wants Claude's safety data in its own Google Cloud Storage bucket and plans to script what it can.

The feature is customer-owned storage in Enterprise Frontier Safeguards (beta), which holds a workspace's Sealed Safety Data in your cloud account. With the Admin API, the notes go in this order:

1. Register the bucket.
2. Download `customer-bucket-setup-gcs.tf` from the Claude Console.
3. Run `terraform init`, then `terraform apply`.
4. Wait 10 minutes for the grants to take effect.
5. Activate the bucket.

Step 2 needs the Console even though registration and activation are API calls. A team that follows the Claude Console path instead waits the same 10 minutes after the apply, then clicks **Test setup** and waits for **Ready**.